A case-management product refreshes the claude.ai chats of a few employees under legal hold. Every hour it asks for those people's chats changed since the last check, sending `user_ids[]` together with `updated_at.gte` to the Compliance API's List chats endpoint.

That pairing is deprecated. Combining `user_ids[]` with any `updated_at.*` bound will be rejected with a 400 error after September 22, 2026.

The replacement on this Claude Enterprise endpoint is the organization-wide walk. The product drops `user_ids[]`, sets `order_by=updated_at`, and pages forward by passing `last_id` as `after_id`. It then selects the held employees' chats from the results, where each chat's `user` object carries an `id` to match against. Saving the final `last_id` lets the next hourly run resume there. The user-filtered listing remains the right tool for exports ordered by `created_at`.